**Checking connectivity to the Claude API**

A connectivity check for the Claude API is a programmatic procedure with three steps. First, the developer creates an API key, which is done after logging in to a Claude Console account. Second, the developer uses that key to make a test request to the API. Third, the developer verifies that the request succeeded, which can include examining the response status code, the response body and any error messages.